Nadia's export feature works, but the game developer isn't proud of it. She suspects that she rewrote a helper the codebase already has and that one loop does needless work. She wants the code tidied before a teammate reads it.

Claude Code's bundled `/simplify [target]` skill reviews changed code for cleanup opportunities and applies the fixes. Four review agents run in parallel. They cover reuse of existing helpers, simplification, efficiency, and whether the change sits at the right level of abstraction. A path or PR reference points the review at a specific target.

```
/simplify
/simplify src/export
```

Nadia shouldn't read a finished cleanup as proof that the feature is right, because `/simplify` doesn't look for correctness bugs. To find bugs in the export code, she runs `/code-review`.